**Grouping local sessions by person**

Email addresses make a poor grouping key for local sessions, the Claude Enterprise conversations on users' machines that the Compliance API lists. The address disappears once an account is deleted, and also once the person no longer belongs to any organization readable by the Compliance Access Key; `user.email_address` then comes back `null`. Grouping by workspace has a gap too, because a session not tied to a workspace returns `workspace_id` as `null`. Of these three fields, the one that is present on every session object and outlives account deletion is `user.id`.